Lena produces a weekly panel show recorded over Zoom, and she wants her software to combine sound and picture live so that lips match voices. Her developer asks how the incoming feeds should be arranged. According to the RTMS connection reference in the Zoom plugin, found in Anthropic's knowledge-work-plugins repository, Unified mode suits this job. Unified mode uses one connection for all media. The reference lists it as best for real-time audio+video streaming or muxing, meaning merging the tracks into one output, where synchronization matters. The alternative, Split mode, opens one connection per media type and is the reference's pick for most use cases. Because Lena's show depends on sound and video lining up, her case falls under Unified.